A file check in Inference hooks (beta, Claude Enterprise) is not a hard boundary. It lets an organization's AI security server allow or deny some uploads on claude.ai, but it doesn't cover every Claude product. It also doesn't cover every way that content reaches Claude. A member who sets out to get around the check can do so.